**Long, silent commands and MCP client idle timeouts**

A long command that produces no output can look idle to an MCP client, and an idle timeout can then abort it. Claude Code addressed this on September 14, 2026 in version 2.1.271 by having a tool call in progress emit an update at 30-second intervals, which also let clients display the call as still running. The change was made to `claude mcp serve`.